# Relevance feedback in the enterprise-search skill

A search ranker decides which documents appear first, and it can learn from what happened to the results it returned. The Glean Client API accepts that information at `POST /rest/api/v1/feedback`, which reports actions that a user or an agent took on search results. The enterprise-search skill, part of Anthropic's claude-tag-plugins repository, uses this endpoint as one of its three Glean calls.

A feedback request has two fields, and both are required. The first, `event`, is a string naming the action, such as `UPVOTE`, `DOWNVOTE`, `CLICK`, `VIEW`, `DISMISS` or `SEEN`. The second, `trackingTokens`, is an array of strings holding the per-result tokens that came back with the search results.

The skill sorts the events it uses into three groups:

| Event | What it signals |
|---|---|
| `UPVOTE` / `CLICK` / `VIEW` | The result helped: it was read and relied on. |
| `DOWNVOTE` / `DISMISS` | The result did not help: it was opened or considered, then rejected. |
| `SEEN` | An impression and nothing more. |

The first two groups carry a judgment about usefulness. A document that the agent read and built its answer on belongs in the first row, and a document that it weighed and set aside belongs in the second.

`SEEN` carries no such judgment, since it marks only an impression. The skill's API reference describes it as usually unnecessary, because backends record impressions at search time.